**Q: How should I organize a one-page CMEK briefing for the department heads who use Claude Enterprise?**

Use three headings, because Anthropic sorts the coverage of customer-managed encryption keys (CMEK) on Claude Enterprise the same way. The first is data encrypted with your key, such as chat content and attachments. The second is features that turn off or change, such as Claude in Slack and artifact sharing. The third is data that stays under Anthropic's key, such as users' account data.

Make clear that the third heading describes encryption, not availability. The features that store that data stay available, except the standalone Claude Design app, which is retired. Some of those features can be turned off in **Settings**. Also note that the published list of turned-off or changed features is not exhaustive.